A plan, in Claude Managed Agents, is a program that an agent writes and that a workflow run follows. Each run has one. Two kinds of agent are available to a plan. Predefined agents are the saved agents listed in the `predefined_agents` field of the workflows configuration. Inline agents are agents that the plan defines itself, and they are not saved.